**`chunk_by_section` (Python)**

`chunk_by_section(document_text)` is the section-based chunking function in the Claude Academy course "Claude with Amazon Bedrock". It divides a markdown document into chunks for RAG (Retrieval Augmented Generation) by splitting at its `##` headers, using the pattern `r"\n## "` with `re.split`. Like other structure-based chunking, it depends on consistent formatting and won't work reliably on plain text files.

```python
import re

def chunk_by_section(document_text):
    pattern = r"\n## "
    return re.split(pattern, document_text)
```